Makebox is the connector included in Order Management for Etsy, a plugin in the Claude marketplace for managing Etsy orders in chat. The plugin's listing shows that Makebox connects to mcp.makebox.ai. It appears under "What's included" together with the plugin's six skills, which handle tasks such as shipping priorities, packing lists and tracking numbers.